No one on the team behind a ski-resort concierge bot ever set a beta header, yet their Go service gets customer records from Claude Platform with no sign of whether Anthropic has restricted or banned anyone.

The service reaches user profiles (per-customer `uprof_` records) through `client.Beta.UserProfiles`. Some releases of the beta namespace add a user profiles beta to `anthropic-beta` on their own, and `user-profiles-2026-09-04` and earlier user profiles betas leave out `enforcement_status` and `enforcement_actions`. Switching to `client.UserProfiles` is the fix. Other SDKs and the CLI follow the same pattern:

| Tool | Call this | Instead of |
| --- | --- | --- |
| Python | `client.user_profiles` | `client.beta.user_profiles` |
| TypeScript | `client.userProfiles` | `client.beta.userProfiles` |
| C#, Go | `client.UserProfiles` | `client.Beta.UserProfiles` |
| Java | `client.userProfiles()` | `client.beta().userProfiles()` |
| PHP | `$client->userProfiles` | `$client->beta->userProfiles` |
| Rust | `client.user_profiles()` | `client.beta().user_profiles()` |
| CLI | `ant user-profiles` | `ant beta:user-profiles` |